Analyzing financial data through a chat conversation, with interactive data visualization alongside Claude's capabilities, is the pattern shown by one starter project for the Claude API. Developers looking for that combination of chat and interactive visualization will find it in the anthropics/claude-quickstarts repository on GitHub, where Claude Quickstarts lists it under the name Financial Data Analyst.